**Q: I want Code Review to use a skill that comes from a plugin. Could I point `REVIEW.md` at it, or symlink it into `.claude/skills/`?**

Neither works. Claude Code's Code Review includes skill guidance only from a path of the form `.claude/skills/<folder>/SKILL.md` in the repository. Bundled, personal, and plugin skills can't be included directly, nor can any other file under `.claude/`. Copy that guidance into a file at the repository root beside `REVIEW.md`, then include it by name, for example `@review-api.md`.

Symbolic links are ruled out as well. An included `SKILL.md` must be committed as a regular text file, so if the file or any folder in its path is a symbolic link, replace the link with a copy. Either kind of include needs `REVIEW.md` to be read from a protected branch.